# Questions and answers: export files in Claude Desktop on 3P

**How can a user's data move to another device?**
Claude Desktop on third-party (3P) supports two methods: an export, which produces a zip file for import, and a copy of the data to the new device.

**Which settings control export and import?**
Administrators use `enabled` and `exportEnabled`, both under `claudeAiImport`. The second depends on the first: `exportEnabled` does nothing unless `enabled` is on.

**Is the zip file encrypted?**
No. Its contents are copied as they are.

**Can a secret end up in the file?**
Yes, if it is written in exported content. A password or API key inside a session, a project file, a design, a slide deck, memory, a scheduled task, a skill, a plugin or the arguments of a local MCP server is exported with that content.

**Do sign-ins and saved provider API keys go into the export?**
They don't. Sign-ins, connector tokens and saved provider API keys stay on the old device.

**What about the secrets that local MCP servers use?**
It depends on where the secret sits. For local MCP servers that users added, the values of environment variables stay on the old device. A key written in a server's arguments is copied into the file.

**What should administrators tell users?**
Users should import only exports that they made themselves, keep the file private, and delete every copy once they no longer need it.